**Exercise with solution: issue a new GitHub token to an existing session (Claude Managed Agents, Java SDK)**

**Problem.** A service holds `session`, a Claude Managed Agents session whose only resource is a mounted GitHub repository. A session resource is something attached to a session, and a repository resource includes an authorization token. A new token, `"ghp_your_new_github_token"`, has been issued. The service knows the session ID but never recorded the resource ID. Write the Java that puts the new token in place, and answer three questions: which call reveals the resource ID, which identifier is the first argument of the update, and which import the update needs.

**Solution.**

```java
import com.anthropic.models.beta.sessions.resources.ResourceUpdateParams;

var listed = client.beta().sessions().resources().list(session.id());
var repoResourceId = listed.data().get(0).asGitHubRepository().id();

client.beta().sessions().resources().update(repoResourceId, ResourceUpdateParams.builder()
    .sessionId(session.id())
    .authorizationToken("ghp_your_new_github_token")
    .build());
```

**Answers.**

1. Listing reveals the ID. `client.beta().sessions().resources().list(session.id())` returns the session's resources, `data().get(0)` takes the first one, and `.asGitHubRepository().id()` reads the ID from that GitHub repository entry.
2. The resource ID leads the argument list of `update`. The session ID is not a positional argument there, and it is set on the builder with `.sessionId(session.id())`. In `list`, by contrast, the session ID is passed directly.
3. `ResourceUpdateParams` is imported from `com.anthropic.models.beta.sessions.resources`.

Both calls go through `client.beta()`. The update acts on the session that already exists, and the replacement token is supplied through `.authorizationToken(...)` on `ResourceUpdateParams.builder()`.